**`inline-tools-2026-09-15` and same-name tool changes**

The `inline-tools-2026-09-15` beta lets an app send a changed tool definition by value. Where it is available, that is the way to handle a tool whose definition changes under the same name on Claude API models with preserved thinking, such as Claude Fable 5.2. On those models each thinking block's `signature` records the set of `tools`, so rewriting a definition invalidates reasoning. Where the beta is not available, the recommendation is to freeze each tool's text for the life of the conversation and replay it. The frozen text is stale but valid.